**When an attach error blames the bucket, my instinct is to register a fresh one and retry. Bad idea?**

Often, yes. Three Admin API attach errors in Enterprise Frontier Safeguards (EFS, in beta) concern your Cloud Storage bucket:

- `storage_not_attachable`: the bucket isn't activated, or `external_storage_id` doesn't name External Storage (Anthropic's record of a bucket) in your organization. Activate it or correct the ID, then resend. For any other reason in the `message`, contact your account team.
- `storage_profile_mismatch`: bucket and workspace need the same user profile, or both none. Follow the `message`.
- `storage_verification_failed`: follow `error.details.failed_checks`.

After that last error, contact your Anthropic account team before registering another bucket. Do the same if Anthropic refuses the bucket when you save in the Claude Console.